An engineer at a freight brokerage has received a tunnel ID and a domain from his Claude Enterprise Owner, and he has verified the release's image digests. He needs somewhere to put these values so Docker Compose can start the stack that connects his shipment-tracking MCP server.

A Docker Compose install of an MCP tunnel keeps them in a `.env` file in the deployment directory. Four variables go there: the tunnel's ID, its domain, the proxy image (`tunnel-gateway`) and the tunnel client image (`tunnel-client`).

```bash
mkdir -p mcp-tunnel/config && cd mcp-tunnel
cat > .env <<'EOF'
TUNNEL_ID=tnl_01...
TUNNEL_DOMAIN=abc123.tunnel.anthropic.com
PROXY_IMAGE=us-docker.pkg.dev/anthropic-public-registry/images/tunnel-gateway@<gateway-digest>
TUNNEL_CLIENT_IMAGE=us-docker.pkg.dev/anthropic-public-registry/images/tunnel-client@<client-digest>
EOF
```

He replaces the example ID and domain with his own and fills both placeholders with the verified digests, each starting with `sha256:`. The remaining setup commands run from the `mcp-tunnel` directory.